Six months into using Claude Code, a museum audio-guide company decides it wants a trend chart reaching back to the first week. Nobody saved the numbers along the way, and the developer assigned to the chart fears they have expired.

The Claude Code Analytics API retains historical data and keeps it accessible, and no deletion period is specified for it. The chart can therefore be backfilled. Since `starting_at` returns metrics for a single UTC day, the backfill makes a request per date:

```python
from datetime import date, timedelta

base = "https://api.anthropic.com/v1/organizations/usage_report/claude_code"
start = date(2025, 9, 8)
urls = [f"{base}?starting_at={start + timedelta(days=i)}&limit=1000"
        for i in range(180)]
```

Each request needs Admin API credentials. When a response has `has_more` set to `true`, its `next_page` value goes into the `page` parameter.